Training data and working memory are separate things for a Claude model. The first is the large corpus the model learned from. The second is the text available for reference during one particular response: the request's contents and the reply itself as it is produced. On the Claude API, that second body of text is called the context window.